**The "Tabs" landmark in Claude Docs**

"Tabs" is the landmark a screen reader uses for the list of doc tabs (a doc's own tabs) when Claude Docs shows that list beside the text. The doc tabs button doesn't open the list in this layout, so press Tab from the doc's toolbar to reach it. Docs you can only view or comment on have two more routes: Escape from the text goes straight to the list, and Tab from the panel's header also gets there if the toolbar has no buttons for you.